**What are my model options for compacting with a verbatim tail on Azure-hosted Microsoft Foundry? I'd like the newest Opus.**

Claude Opus 5.6 isn't among them. Microsoft Foundry (hosted on Azure) has the smallest list of any platform for keep-tail compaction, the beta feature (`compact-2026-09-04`) that condenses older turns into a summary and keeps recent turns word for word. Its seven models are Claude Opus 5.5, Opus 5, Opus 4.8, Sonnet 5.6, Sonnet 5.5, Sonnet 5 and Haiku 5.5.

Missing from the Azure-hosted list are all Claude Fable and Claude Mythos models, along with Opus 5.6, Opus 4.7, Opus 4.6 and Sonnet 4.6. Microsoft Foundry (hosted on Anthropic) does list Opus 5.6 for this feature.